Which settings give cost-quality control when calling Claude from the C# SDK? Two request properties work together. The first is adaptive thinking, written as `Thinking = new ThinkingConfigAdaptive()`. The second is an effort level nested under `OutputConfig`, chosen from low, medium, high and max. In code those levels are members of the `Effort` enum: `Effort.Low`, `Effort.Medium`, `Effort.High` and `Effort.Max`.

```csharp
OutputConfig = new OutputConfig { Effort = Effort.Max },
Thinking = new ThinkingConfigAdaptive(),
```